The `max_content_tokens` setting guards against inadvertently fetching large content with the web fetch tool on Claude Platform. Without a suitable limit, a big page or PDF can consume excessive tokens. The right value depends on the use case and the budget. In the Messages API the setting goes on the `web_fetch` tool in `tools`, and in Managed Agents it goes on the agent toolset's `web_fetch` entry.